Files and GitHub repositories can both appear among a Managed Agents session's resources, so Java code that inspects them has to find out which kind each entry is before reading its ID and type. The Anthropic Java SDK models this as a discriminated union with paired check and unwrap methods: `isGitHubRepository()` with `asGitHubRepository()`, and `isFile()` with `asFile()`. The entries come from `.data()` on the result of `client.beta().sessions().resources().list(session.id())`.

```java
for (var entry : client.beta().sessions().resources().list(session.id()).data()) {
    if (entry.isGitHubRepository()) {
        var repo = entry.asGitHubRepository();
        System.out.println(repo.id() + " " + repo._type());
    } else if (entry.isFile()) {
        var mounted = entry.asFile();
        System.out.println(mounted.id() + " " + mounted._type());
    }
}
```